**Q: Hi! I'm new to Zoom development and have a meeting embedded in my app with the Meeting SDK. I'd love to get the text of what people said, both live and once the call is over. Where in the SDK do I find that?**

You won't find it there. The meeting-sdk reference in the Zoom plugin for Claude (anthropics/knowledge-work-plugins) lists "No transcript access" among the Zoom Meeting SDK's limitations and sends developers to two other Zoom surfaces. The choice depends on timing. For real-time transcript access, while the meeting is running, use RTMS. For meeting summaries and transcripts after the meeting, use the Zoom REST API. Since you want both, your app would need both. The Meeting SDK's AI Companion controller only reports status and available features, for example whether Smart Summary is available.